Scott MacVicar, who leads Stripe's developer infrastructure team, frames the AI opportunity in four quadrants: humans only, humans with agents, agents with humans, and agents only. In Anthropic's customer case study about Claude Code at Stripe, he described where the company stood at the time: "We're pushing things into humans with agents and agents with humans." He added, "The desire is to get to that top quadrant of agents only."